Two different needs on Claude Platform lead to two different budget features. A developer who wants the model to pace its own work inside one agentic loop, guided by a token allowance, uses `task_budget` on the Messages API; that allowance is only advisory. A developer who wants the platform to impose a firm dollar ceiling on a single agent session needs a Managed Agents session budget instead. That cap is expressed in cents: an amount of "500" equals five dollars. Unit, enforcement and scope all differ between the two.